Users of a web-based coding service pick a project and then wait while the agent's process starts. The backend developer would like to start it while they browse the project list, but at that moment she knows neither the folder nor that user's options.

The Claude Agent SDK for TypeScript added a pair of alpha APIs for this in version 0.3.282. `prewarm()` starts a Claude Code process before its session is known. `SpareProcess.claim()` later binds that spare process to a folder and its per-session options. She can call `prewarm()` when the project list opens and `claim()` once the user chooses.

Both were released as alpha. Version 0.3.349 also changed `prewarm()`, along with `query()` and `startup()`, to copy options such as `mcpServers`, `agents`, settings and tool lists, so later changes to those objects are not sent.